A product manager at an auto insurer is sketching what an automated adjuster should be able to do, and he wants a realistic list of actions to hand his engineers.

The claims agent in the Claude Cookbook's Cost Optimization guide, built on the Claude API in Python for the fictional Acme Insurance, offers a template with 12 tools. Eight are investigation actions: `get_claim`, `get_policy`, `get_customer_history`, `lookup_repair_estimate`, `check_fraud_signals`, `get_damage_photos`, `calculate_payout` and `request_docs`. The other four are terminal verdict tools, which record the decision and which the agent loop watches for: `approve_claim`, `deny_claim`, `route_to_supervisor` and `refer_to_siu`.

He can copy the split by listing the lookups and requests that gather evidence, then listing the possible outcomes separately. All 12 definitions go into a single list that is passed in the `tools` parameter.